A founder of a small logistics software firm has decided to start cold-calling, but she has no list of people to ring and no phone numbers she trusts. She already works in Claude every day and would like to assemble the list there.

The Lusha plugin, listed in the Claude marketplace at claude.com/marketplace/plugins/lusha, is built for that job. Its listing describes prospecting, enriching and building call-ready lead lists on Lusha's B2B (business-to-business) intelligence platform. Prospecting means finding potential buyers, and enriching means adding details such as contact information to them. The plugin draws on three things: verified phone numbers, company signals and lookalike targeting, which finds companies or contacts that resemble a set of references. The founder would begin on the listing page, which has an "Add to Claude" link.